For answer engine optimization (AEO), generative engine optimization (GEO) and AI SEO, the Claude marketplace carries a plugin whose job stops at reporting and advising. Writing content and publishing content are both outside what it does, so a site owner receives reports and recommendations rather than new pages. That plugin is Atlan's AEO Skills, in full "AEO Skills: AI Visibility Audit and Reports".